**Security question about downgrades. Could an MCP server pass off one of our agent tokens as a grant once self-hosted Claude Managed Agents is on the old release?**

It could, if the old release's `agent_identity.direct.audiences` setting lists an authorization server. In workload authorization grants (beta), a grant is the short-lived JWT that your server signs and trades at the authorization server for an agent's OAuth access token. With that authorization server among the audiences, an MCP server could offer an agent token there as a grant.

Close that path by keeping two values out of the old release's `agent_identity.direct.audiences`: the issuer URL and the token endpoint. Do this for each authorization server, and check both values, since removing only one leaves the rule unmet.